**Q: I URL-encoded my filename like any good URI, `file:///sales%20report.csv`, and the file my MCP App saved from Claude has an underscore and a stray "20" in it. Why?**

Percent-encoding isn't decoded in the file name of an `app.downloadFile` `uri`, and `%` is one of the characters that gets replaced with `_`. Your `%20` therefore never turns into a space. Write a literal space instead, as in `file:///sales report.csv`. Other characters that become `_` in the saved name include `:`, `"`, `*`, `<`, `>`, `|`, `~`, and `\`. If your MCP App builds names from values like times containing colons, expect underscores in those positions. The saved name is the last path segment of the `uri`.